**Rate limiting Opus in Claude Code**

Rate limiting is the most effective way to block Opus model access in Claude Code for a whole organization. Claude Console users configure it through the rate limits of their Console organization. Organizations that run Claude Code on Bedrock or Vertex set the Opus rate limit to 0 in their Bedrock or Vertex project settings. The rate limit matters because users may still be able to switch models inside Claude Code even when Opus has been disabled in Vertex.